**One helper for uploaded files and pasted links**

A Python app built on the Claude API lets people either upload a PNG or paste a web address. The upload needs an object with the encoded bytes in `data` and the format in `media_type`; the link needs an object with the address in `url`. The field that distinguishes the two shapes is `type` inside the image block's `source`, set to `"base64"` or `"url"`.

```python
import base64

def png_block(raw_bytes):
    data = base64.standard_b64encode(raw_bytes).decode("utf-8")
    return {"type": "image",
            "source": {"type": "base64", "media_type": "image/png", "data": data}}

def link_block(address):
    return {"type": "image", "source": {"type": "url", "url": address}}
```